**Q: Do I have to rerun the same Civic IQ search every morning?**

Not if you have a paid plan. Civic IQ, the Claude marketplace listing for selling to US state and local government, can save a search as an alert and email you new results. Two schedules are offered: daily or weekly. Alerts are part of Civic IQ's paid plans, and the free plan, which includes RFP search, signal search and limited contact lookups, does not list them. Among the tools named in the listing are `create_alert`, `list_alerts` and `delete_alert`. Managing your own alerts is also the only thing Civic IQ changes, since the rest of what it does is read-only.